Deciding where a support ticket goes, and how it ranks against others, might depend on the language it is written in, the type of customer, the applicable service level agreement (SLA) and the ticket's urgency. A developer automating this work with Claude should consider each of those factors. Alongside them sits the question of what the customer wants, and Claude routes well in direct proportion to how clearly the system defines its categories. The labels for the customer's purpose are called user intent categories, and accurate classification depends on defining them well.